Platform engineer Joaquín looks after several Managed Agents resources for a travel company. His teammates keep asking who changed what, and he would like those resources kept as files in the team's repository, with a history like the rest of their code.

The `claude-api` skill has a recommendation for this. Claude Code 2.1.282 updated the skill to recommend `ant apply` for keeping Managed Agents resources as version-controlled files:

```bash
ant apply
```

The recommendation fits Joaquín's goal because it concerns exactly that arrangement, with the resources kept as files under version control. The change in Claude Code 2.1.282 was an update to the skill's guidance: `ant apply` is the command that the `claude-api` skill names for this purpose.